A wealth manager's assistant notices that a chart on a widescreen slide seems to run off the right edge. To confirm it from the file's markup, he needs the exact size of the page that everything must fit on.

The PowerPoint XML reference of the pitch-deck skill, found in the Pitch Agent plugin of the anthropics/financial-services repository, gives the common 16:9 slide dimensions in EMUs, the unit PowerPoint's XML uses for positions and sizes. The width is 12192000 EMUs, or 13.333 inches. The height is 6858000 EMUs, or 7.5 inches.

His check is simple addition. A shape's horizontal offset `x` plus its width `cx` should not exceed 12192000, and its vertical offset `y` plus its height `cy` should not exceed 6858000. A chart placed at `x="8000000"` with `cx="5000000"` ends at 13000000, past the right edge of a slide of these dimensions.